**`pip install --upgrade` for scvi-tools**

`pip install --upgrade scvi-tools` brings the scvi-tools package to its latest version, according to the scvi-tools environment setup reference in the bio-research plugin (GitHub repository anthropics/knowledge-work-plugins). A longer form of the command adds scanpy, anndata and torch, and the reference labels it "Upgrade all dependencies". The two forms are:

```bash
# Upgrade to latest
pip install --upgrade scvi-tools

# Upgrade all dependencies
pip install --upgrade scvi-tools scanpy anndata torch
```